Input sources and API endpoints are both restricted on `bedrock-mantle`, the Messages API endpoint of Claude in Amazon Bedrock. Among input sources, URL sources for images and documents are not available, and neither is the Files API. Among API endpoints, five are not available: Message Batches, Models, Admin, Compliance, and Usage and Cost. Claude Managed Agents, with its own endpoint, falls outside these restrictions and has its own list.